# Engagement-Scoped State in Zoom Contact Center Apps

Among the partner-built plugins in Anthropic's knowledge-work-plugins repository on GitHub is the Zoom plugin, a Claude plugin for planning, building, and debugging Zoom integrations. One of its use-case guides, "Contact Center App Lifecycle and Context Switching," addresses a single design goal: a Zoom Contact Center app that survives engagement switching without losing in-progress work.

## The problem

An agent in Zoom Contact Center can move between active engagements. When that happens the visible context changes, but the app instance may remain alive. One running instance can therefore be shown against one engagement and later against another. The guide distinguishes global state, which all engagements share, from engagement-scoped state, which belongs to one engagement. It says that global state leads to data corruption and agent frustration.

## The remedy

The second half of the guide's recommended pattern ties data to the engagement. Drafts and workflow state are stored by `engagementId`. A context switch causes the app to load the state of the target engagement. Data for an engagement is finalized or cleared when that engagement reaches its end state.

## Switching is not ending

Two of the failure modes that the guide lists come from confusing a change of view with an ending. The first is hard cleanup on a tab switch, when the proper moment for cleanup is engagement end. The second is the assumption that visibility equals process lifetime. Whether the app is on screen and whether its process is still running are separate questions, and the guide warns against treating them as one.